**Q: If my agent asks for three custom tools and the first one is slow, do the other two queue behind it? And what if posting a result fails? This is Claude Managed Agents with the Python SDK.**

In the reference custom tool loop, the `async` pattern for the beta sessions API, calls are answered side by side, so they proceed concurrently. The loop also retries failed event sends. Its `send` helper catches `APIError` and sorts failures by status:

```python
status = getattr(error, "status_code", None) or 500
if status in (401, 403):
    raise
if status < 500 and status not in (408, 409, 429):
    return  # a retry can't change this answer
await asyncio.sleep(10)
```

So 401 and 403 are raised, 408, 409, 429 and server errors are retried after 10 seconds, and other refusals are dropped.